During a code review, a backend developer spots a request that only reads a tunnel's secret yet uses POST. It looks like a mistake to him, and he starts drafting a comment to switch it to GET.

The method is intentional. In the Claude API's Tunnels API, the Reveal Tunnel Token endpoint is `POST /v1/tunnels/{tunnel_id}/reveal_token`. It is exposed as POST so that the connector token, the credential used to run the tunnel, does not show up in intermediary access logs. The code should keep the POST, which in curl looks like `-X POST` together with `-H 'Content-Length: 0'` for the empty request.

The Tunnels API is in research preview. It requires the `anthropic-beta: mcp-tunnels-2026-06-22` header and may change without a deprecation period.